**Claude carried on as if the handoff never arrived**

After a batch of tool results, an application using the Claude API passes on a handoff note describing which tasks remain, and the model's next turn takes no account of it. This can happen with Claude Opus 5.6 when a decision or handoff note follows tool results with nothing to present it. The remedy is to start the note with a line that introduces it, so that the first thing Claude Opus 5.6 reads in the note explains what the note is.